Removing background noise from the protein measurements of a CITE-seq dataset is one use of a trained totalVI model. In `citeseq_totalvi.md`, from the scvi-tools skill of Anthropic's Bio-Research plugin, the first returned value is discarded with `_` and the second is saved under the `obsm` key `"protein_denoised"`.

```python
_, protein_denoised = model.get_normalized_expression(return_mean=True)
adata.obsm["protein_denoised"] = protein_denoised
```

To normalize to one particular batch, `transform_batch` can optionally be passed to the same method, `get_normalized_expression`.